Setting a workspace's rate limits on Claude Platform, or looking up the limits already configured for an organization and its workspaces, is done through one API. On Claude Models on Google Cloud (Anthropic managed), the lookups are what is listed as callable: `GET /v1/organizations/workspaces/{workspace_id}/rate_limits` for a workspace and `GET /v1/organizations/rate_limits` for the organization. These endpoints belong to the Rate Limits API.